The mcp-builder skill is a guide for creating high-quality MCP (Model Context Protocol) servers, the kind that enable LLMs to interact with external services through well-designed tools. Its instructions are in `skills/mcp-builder/SKILL.md` in Anthropic's anthropics/skills GitHub repository, a collection of skills, which are folders of instructions, scripts and resources that Claude loads dynamically for specialized tasks. The skill's description says to use it when building MCP servers to integrate external APIs or services, whether in Python (FastMCP) or Node/TypeScript (MCP SDK).